**Q: We run one Claude Enterprise MCP tunnel install through Argo CD and another through `kubectl apply`. What replaces `helm uninstall` when stopping them?**

Both use the Helm scale and wait commands, with `helm uninstall` and its preceding `&&` dropped. On Argo CD, disable automated sync before running anything.

```bash
kubectl -n mcp-tunnel scale deployment/mcp-tunnel --replicas=0
kubectl -n mcp-tunnel wait --for=delete pod --timeout=330s \
  -l app.kubernetes.io/instance=mcp-tunnel,app.kubernetes.io/component=gateway
```

After the pods have disappeared, finish according to the tool:

- **Argo CD:** Delete the Application for this install.
- **`kubectl apply`** (including Kustomize): Delete from the cluster the resources defined in this install's manifests.

Use each install's own cluster context, and swap in its name if it isn't `mcp-tunnel`.